**Default compaction trigger**

The default compaction trigger in Claude's beta Messages API is an input-token trigger set at 150,000 tokens unless you configure it otherwise. Compaction is the server-side operation that summarizes a context and closes it. While an input-token trigger is in effect, each `compaction` entry in `usage.iterations` closes a context that had reached at least the threshold. The threshold is a floor rather than an exact size, because the context can exceed it by the final iteration's output and tool results.